San Francisco, Austin and London are very different markets for pay, so a benchmarking request should always name a place. A question like "What should we pay a Senior Software Engineer in SF?" does this by stating the city. The advice to specify location every time is the first of three tips in `/comp-analysis`, the compensation skill of Anthropic's HR plugin.